**Reasoning pane went empty after a move to Claude Opus 4.7**

*Same Python handler as before, adaptive thinking requested, but there's nothing in the thinking text now. Did my event parsing break?*

Check the request before the parser. The `thinking` parameter of the Claude API has a `display` field, and its default is omitted on Fable 5/5.1/5.2, Mythos 5/5.1/5.2, Opus 4.7+ and Sonnet 5+. Omitted means the thinking text comes back empty, which can explain what you see on Claude Opus 4.7. Opt in to summarized thinking text by passing this to `client.messages.stream(...)` in the Anthropic Python SDK:

```python
thinking={"type": "adaptive", "display": "summarized"}
```

The summary is then read from `event.delta.thinking` on `"thinking_delta"` deltas. If you later move to Claude Opus 5.6 or Claude Sonnet 5.6, note that a summary arrives there only when its thinking block finishes.